**Claude Opus 4.5 and Claude Sonnet 4.5: status and prefill**

Claude Opus 4.5 is deprecated on Anthropic-operated platforms, and Claude Sonnet 4.5 is retired on those same platforms. Partner-operated platforms set their own retirement schedules. Each of the two models has a recommended replacement, and those replacements don't accept a prefill. A prefill is an `assistant` message that you write and put last in `messages` in a Claude Messages API request so that Claude continues it. Code that depends on that technique has to change when it moves to the replacements.